An election-night results explainer at a local news outlet needs its own Claude project area for a few weeks. The team wants both setup and teardown scripted, and someone suggests closing it early "since we can reopen it."

The Admin API on Claude Platform handles both steps for workspaces. In the Python SDK, with an Admin API key in `ANTHROPIC_API_KEY`:

```python
client = anthropic.Anthropic()

workspace = client.organization.workspaces.create(name="Production")
print(workspace.id, workspace.name)
```

Teardown passes the workspace's ID:

```python
workspace = client.organization.workspaces.archive("wrkspc_01JwQvzr7rXLA5AGx3HKfFUJ")
print(workspace.id, workspace.archived_at)
```

Reopening is not possible, because archiving can't be undone. Within seconds, every Developer API key created for that workspace is archived, and keys scoped to the organization can no longer act in it. Historical data is kept for reporting. The team should archive only after the explainer has stopped sending traffic. The default workspace cannot be archived at all.